**What makes a great CLAUDE.md**

A CLAUDE.md file supplies Claude Code with project context. Anthropic's claude-plugins-official repository includes the CLAUDE.md Management plugin, whose claude-md-improver skill describes a great file in two ways: by the principles it follows and by the parts it may contain.

The skill names four key principles. A great CLAUDE.md is concise and human-readable. Its commands are actionable and can be copy-pasted. It holds project-specific patterns, not generic advice. Finally, it records non-obvious gotchas and warnings. The first two principles govern how content is written, while the other two govern what content is worth including.

For structure, the skill lists eight recommended sections and says to use only those that are relevant. Four of them describe how the code is run and organized. Commands covers build, test, dev and lint. Architecture covers the directory structure. Key Files identifies entry points and config. Code Style records the project's conventions.

The remaining four describe what a person needs while working in the project. Environment lists required variables and setup. Testing holds test commands and patterns. Gotchas collects quirks and common mistakes. Workflow explains when to do what.

Principles and structure line up in places. The principle about non-obvious warnings corresponds to Gotchas, the principle about copy-pasted commands applies to both Commands and Testing, and the principle about project-specific patterns fits the conventions kept under Code Style.